Seedance R2V, the reference-to-video mode of Seedance 2.0 in QuickDesign, adds natural micro-motion by itself, according to the QuickDesign skill's reference file `first-frame-not-camera-motion.md` in anthropics/claude-plugins-community. The file's examples of that micro-motion are the subject breathing, slight head turns, hand gestures and ambient parallax. It concludes that prompt design for a multi-segment video comes down to picking the starting frame for each segment and letting Seedance handle the rest.